An administrator holding an `sk-ant-admin...` key can't use it against Claude Models on Google Cloud (Anthropic managed): Admin API keys don't work on that platform, and the majority of the Admin API endpoints are absent from it. For workspace management, and for the three CMEK (customer-managed encryption key) steps of registering, verifying and attaching a key, the place to go is the Claude Console.